**Page size when listing agent versions on Amazon Bedrock**

Twenty versions is the most that one page holds by default when a caller lists the versions of a Managed Agents (beta) agent through the Claude API on Amazon Bedrock. A caller who wants a different cap per page can set one, up to a ceiling of 100. The List Agent Versions endpoint reads that cap from its optional int32 query parameter `limit`, shown here at its maximum:

```
GET /anthropic/v1/agents/{agent_id}/versions?limit=100
```